**Creating or fetching a Zoom Doc through MCP**

Work on Zoom Docs does not go to the main `zoom-mcp` server in the Zoom plugin from Anthropic's knowledge-work-plugins repository. The tools officially documented on the Zoom Docs MCP page are `create_file_with_content` and `get_file_content`. For a request to create a Zoom Doc or fetch one, the plugin's `zoom-mcp` skill directs Claude to the dedicated server named `zoom-docs-mcp`.